**A 404 error on a request that references an uploaded file**

When a Claude API request that refers to a stored file comes back with a 404 error, check whether that file still exists. A request fails with this status if the file ID it sends, the short identifier returned at upload, belongs to a file that has been deleted. This happens, for example, when an app removes an old handbook before its requests have moved to the new handbook's ID. The behavior belongs to the Files API, and deleting the old file last prevents it.